The principal of an independent agency wants her licensed staff to quote small-business commercial insurance from Claude. Before announcing anything, she asks what each person needs in order to begin and whether new logins have to be set up.

The plugin she is considering is MGT Quoting, listed in the Claude marketplace. Using it requires an MGT agency account, and that account must have quoting access. An account without quoting access doesn't meet the requirement.

For sign-in, an agent uses existing MGT credentials. The account matters after sign-in as well, because quotes created with the plugin are saved to the agent's MGT agency account and can be picked up in the MGT agent portal. The principal also has to keep the audience limit in mind: MGT Quoting is for licensed insurance professionals only.